Sign-in is the last piece left for a developer finishing a sales team's app inside Zoom. He would like users to grant access without leaving the Zoom client, but he can't be sure every salesperson's client version allows that. The Zoom plugin's zoom-apps-sdk migration guide (GitHub repository anthropics/knowledge-work-plugins) shows how a Zoom App can pick its OAuth flow at runtime, because not all APIs exist in all Zoom client versions.

The app asks `zoomSdk.getSupportedJsApis()` for its `supportedApis` list. If the list includes `'authorize'`, it is safe to use In-Client OAuth through `zoomSdk.authorize({...})`. If not, the app falls back to web redirect OAuth, in this example by sending the user to `/install`:

```javascript
const { supportedApis } = await zoomSdk.getSupportedJsApis();

if (supportedApis.includes('authorize')) {
  // Safe to use In-Client OAuth
  await zoomSdk.authorize({...});
} else {
  // Fall back to web redirect OAuth
  window.location.href = '/install';
}
```